`client.beta.organization.webhooks.create` is the beta method in the Anthropic TypeScript SDK that creates an organization webhook endpoint. It sends POST /v1/organizations/webhooks and returns a `BetaNewOrganizationWebhookEndpoint`. The companion method `client.beta.organization.webhooks.list` sends GET /v1/organizations/webhooks and returns a `BetaOrganizationWebhookEndpointsPage`. Each accepts one object of request parameters and no ID argument. The `client` in the code is an SDK client.

```ts
const endpoint = await client.beta.organization.webhooks.create({ ...params });
// BetaNewOrganizationWebhookEndpoint
const endpoints = await client.beta.organization.webhooks.list({ ...params });
// BetaOrganizationWebhookEndpointsPage
```